An IT administrator at a pharmaceutical company keeps an inventory of every integration staff connect to Claude, recording the exact name of each function it exposes. The clinical operations group has asked for Medidata's integration, and she needs the identifiers for her record.

The Claude marketplace listing for Medidata's MCP Connector for Claude names three callable tools:

```
search_support_documentation
get_ranked_sites
get_supported_disease_areas
```

She notes a difference in counts so it does not confuse later readers. Medidata's description speaks of two tools for its users, Platform Help (queries against Medidata's platform documentation) and Predictive Site Ranking (ranking clinical trial sites for Intelligent Trials customers), while the list under the "Tools" heading has three entries. Her inventory records all three identifiers exactly as written: `search_support_documentation`, `get_ranked_sites` and `get_supported_disease_areas`.